**Faster speed for Opus 5.5 and Fable on Google Cloud**

Users of Opus 5.5 or the newest Fable through Claude Models on Google Cloud (Anthropic managed) gained a speed option above standard on December 17, 2026, with Claude Code 2.1.352. A refusal drops the speed back to standard, and the option wasn't made available in Claude Desktop. The feature is fast mode, reached with the `/fast` command.

```
/fast
```